Wen's game studio keeps its work in a version control system layered inside Git folders, and Wen writes a personal Claude Code plugin to detect it and supply diffs. In those folders, Claude Code keeps using Git's answers.

Claude Code's built-in sec-default mod asks past the user tier (personally installed plugins) first for `vcs.detect` and `vcs.diff`. A working copy or diff answered by the organization's tiers, the built-ins or the engine stands, and for a diff so does their own `unknown`. Only what none of them answered reaches a person's plugins, so a system beside or inside Git needs an organization's plugin.

A person's plugin cannot drop the Git status block. Its claim on the folder a session starts in does, however, drop the shell tools' commit and pull-request steps for the whole session, even after a later `cd` into Git. Git's safety cautions stay in every folder.